One morning Gabriel, an Owner of his company's Claude organization, sees a new status on pull requests in a GitHub repository. Nobody asked him, and he wants it halted everywhere until the teams agree on review rules.

The status comes from Claude Approvals, in public beta for Team and Enterprise plans as part of Claude Ship. Once its prerequisites are met, anyone who can merge a policy file into the default branch can turn it on. A developer with merge rights added `.claude/approvals.yml`, the file of approval rules, and that was enough.

Gabriel doesn't have to chase individual repositories. An Owner or a Claude Ship admin of the Claude organization can turn Approvals off for the whole organization. After that it stays off even when another policy file merges.